**How to Review a `/research` Run Against the Command's Own Rules**

The `/research` slash command in the research-agent demo, part of Anthropic's claude-agent-sdk-demos repository, tells Claude what good research output should contain. Those instructions can be turned into a review of a finished run. A subtopic here means one of the angles into which the topic was divided.

1. **Open the notes.** Look in `files/research_notes/`, where the command says findings are to be saved. Check that the filenames are clear and descriptive and that source URLs are present for citations.
2. **Count sources.** The command's Quality Standards set a floor of 3 sources per subtopic, so tally them for each subtopic separately.
3. **Look at the kinds of sources.** Claude is told to put academic papers, official docs and reputable news first. See whether the URLs reflect that priority.
4. **Test the cross-referencing.** Pick a few claims and confirm that more than one source was consulted for each, since the command asks for claims to be cross-referenced from multiple sources.
5. **Find the disagreements.** Where sources conflict, the conflict should be noted. The Quality Standards also ask for a flag on areas where information is uncertain.
6. **Check the range of views.** Diverse perspectives are one of the four Quality Standards.
7. **Read for gaps.** The last standard reads "Note knowledge gaps for potential follow-up", so missing knowledge should be recorded where it exists.